**Someone left us a Claude API eval repo that hasn't been touched in a while. I've started listing possible grader flaws. Good use of time?**

Not yet. Establish that the code runs before you audit anything deeper. There are two ways to do it: run the eval once end-to-end on a handful of cases, or find a recent results file. A surprising number of discussions about eval quality turn out to concern code that does not currently run, and a repo that has sat idle could be one of those. Once you have seen it run, or found recent output, go back to your list of grader concerns and the rest of the health checks.